Skills and scheduled tasks are the two ways Claude handles recurring marketing reports. A skill is a repeatable set of steps written down for Claude, so a report saved as one follows the same process each time it is run. Putting a report on a schedule serves the goal of having it ready on time. A weekly channel readout and a monthly campaign report are both examples of work that fits. Check the approval mode of any newly created scheduled task, since it may be set to act without asking.